**How the Python client limits the effect of idle connection drops**

Some networks close connections that sit idle, and that can make a Claude API request fail or time out with no response. To lessen the effect, the Anthropic Python SDK turns on a keep-alive option for the TCP socket. The measure reduces the impact of those timeouts but isn't a guarantee against them. To override it, give the client a custom value through the option named `http_client`.